# Shell recipe: a one-line digest of an Access Transparency event with curl and jq

This recipe fetches Access Transparency events, the records of Anthropic personnel viewing an organization's covered content on Claude Platform, and condenses one of them into a line of text.

**Step 1. Request the events.** They arrive on the Compliance API Activity Feed under the activity type `anthropic_access`. The Compliance Access Key goes in `x-api-key`.

```bash
curl --fail-with-body -sS -G \
  "https://api.anthropic.com/v1/compliance/activities" \
  --data-urlencode "activity_types[]=anthropic_access" \
  --data-urlencode "limit=50" \
  -H "x-api-key: $ANTHROPIC_COMPLIANCE_ACCESS_KEY" \
  -H "anthropic-version: 2026-10-21"
```

The `created_at.gte` and `created_at.lt` filters narrow the dates. Pagination and the `has_more`, `first_id` and `last_id` envelope behave as they do for all other Activity Feed queries.

**Step 2. Save one activity object as `event.json` and format it.**

```bash
jq -r '[.accessed_at,
        .accessor_department,
        .resource_details.type,
        (.resource_details.id // "-"),
        (.user_profile_id // "-")] | @tsv' event.json
```

**Why these columns.** The line starts with `accessed_at` because that RFC 3339 string is the moment of the access. `created_at` has the same format but marks when Anthropic recorded the event. The access can predate the activity's appearance in the feed; events usually show up shortly after `created_at`, though they can lag.

The second column uses `accessor_department`, the Anthropic team (such as `Safeguards`), because `actor` cannot tell employees apart. Its `type` is always `anthropic_actor` and its `email_address` is always `null`.

`resource_details.type` prints `message` today, the only value of an enum that may gain resource types later. The two fallbacks cover different cases: `resource_details.id` may be null, while `user_profile_id` (tagged format `uprof_...`) exists only when the content was created under a user profile.